Some requests to the Beauty Salon CRM by MakeBox plugin for Claude concern GoHighLevel but have nothing to do with salon work. If none of the other installed skills fits, one component reads or changes those other parts of the CRM. The same component shows the whole range of what MakeBox can do in GoHighLevel. It is listed as more-gohighlevel-tools.